**What should I grep for when a token login is rejected?**

*I'm on call for our self-hosted Claude Managed Agents server and people keep reporting that single sign-on "doesn't work." I'd like to diagnose it from the server logs.*

Ask them for the status code, then search for the matching phrase.

A `401` means the token from the identity provider failed a check. Look for a log line containing `oidc token`, which also states the reason.

A `403` at sign-in means that none of the token's groups match a `roles` entry, the group-to-role mappings in your `auth.issuers` entry. That log line contains `token holds no role`, and the thing to compare is the token's groups against your `roles` list.